# Initiative and scope in Claude Sonnet 5.5

Initiative is how far a model goes without being told. For Claude Sonnet 5.5 it depends on two things: the request itself and the effort level, the Claude API setting that determines how much the model thinks.

At the lower end, the tendency is to pause. During agentic coding at `low` or `medium` effort, Claude Sonnet 5.5 sometimes returns to the user with work unfinished. The check-in can be a request to approve its plan, a question whose answer it could have found itself, or a halt after one piece of a multipart job. A higher effort level is the first remedy to try.

A second tendency runs the other way and appears at every level. Claude Sonnet 5.5 often accompanies a code change with tests, documentation, and small supporting files that nobody asked for, written to match the repository's conventions. More effort brings more of these additions. The change that was requested remains close to the request, and most teams will welcome the extras.

The wording of the request matters as well. Given something as open as "show me what you can do with this," Claude Sonnet 5.5 can begin producing a report, presentation, or video for a user who only wanted ideas. Saying so in the request prevents this, as does a system prompt addition:

```text
When the user asks for ideas, options, or a plan, give them that and stop. Don't start building or changing anything until they say to go ahead.
```

Steering of this kind can be added to existing prompts when the behavior shows up. Prompts from Claude Sonnet 5 should work well as they are, and that model's prompting patterns remain a reasonable starting point. Where the job is among the hardest long-horizon work, an Opus model is the better choice than Claude Sonnet 5.5.